**Several tools, one Claude app, Python. How do I route each tool call to the right function?**

Write a dispatcher that takes the tool's name and its input, checks the name, calls the matching function and returns the result. The Claude Academy course on Claude with Google Cloud's Vertex AI names this function `run_tool` and uses it for the three tools of a reminder system:

```python
def run_tool(tool_name, tool_input):
    if tool_name == "get_current_datetime":
        return get_current_datetime(**tool_input)
    elif tool_name == "add_duration_to_datetime":
        return add_duration_to_datetime(**tool_input)
    elif tool_name == "set_reminder":
        return set_reminder(**tool_input)
```

The `**tool_input` syntax unpacks the provided input into keyword arguments for the function. Every branch has the same shape, so supporting another tool means adding one more `elif` case with that tool's name and function.